**Internal security work and customer traffic in one Console organization**

A company that serves customers through Claude Console can still give its own security team elevated cyber access. The method is separation: one workspace handles only internal work and carries the program, while customer requests run in another workspace without it. The Default workspace is not eligible for the assignment. Without approval for external use, customer traffic must stay out of any workspace enabled for the Cyber Verification Program.